Best-effort cache hits are the guarantee that prompt caching offers inside Claude's Message Batches API. Prompt caching lets the API resume from a prefix it has already processed, and batch requests are allowed to use it. The catch is that a batch is asynchronous: its requests can be processed concurrently and in any order. A developer who submits many requests with one shared prefix should therefore expect some of them to hit the cache, without assuming that all of them will.